**Setting the API address from the environment or a URL object**

Configuring the address that Anthropic's Python client talks to through an environment variable became possible on 2023-11-15, when version 0.7.0 of the Anthropic Python SDK shipped. About four weeks earlier, on 2023-10-18, version 0.5.0 had allowed a URL object from the httpx library, an `httpx.URL` instance, to be passed directly. The argument that took the object was `base_url`.